The `budget_reached` pause applies to sessions launched by a scheduled deployment exactly as it does to other budgeted sessions in Claude Managed Agents (beta). A scheduled deployment starts sessions on a cron schedule and, if it has a `budget`, copies the cap onto each of them. When one session's own list cost reaches that cap, the session pauses with `budget_reached`. Spending by earlier runs of the same deployment does not count toward it.